*What's ProfAI?*

ProfAI is an AI-powered coach from Section, the AI workforce transformation company, and it is built on Claude. Anthropic's case study describes it as delivering personalized, contextual learning at scale, and Section was launching it through its partnership with Anthropic when the study appeared. COO Taylor Malmsheimer framed its value in terms of individual tutoring: "With AI, we've been able to recreate the value of a personal, 1-on-1 tutor for every single student." The product fits Section's broader aim of changing how organizations and individuals adapt to AI.